The formula `1 - e^(-lambda·TTL)` approximates the hit rate of the Claude API prompt cache under Poisson arrivals. Here lambda is the request rate in requests per second and TTL is the cache entry's time to live. It is the fallback for cases where only aggregate request volume is known. As an arithmetic check, a product lambda·TTL of 1 gives about 63%, and a product of 3 gives about 95%.

```
hit rate ~ 1 - e^(-lambda·TTL)
```